`owner` and `host` are the placeholders at the start of Claude Tag Bundle repository entries. `owner` stands for a GitHub organization. `host`, used in `host/owner/repo` and `host/owner/*`, stands for a GitHub Enterprise host, and it is never `github.com`. A github.com repository has no prefix and is written as `owner/repo` or covered by `owner/*`. The two forms with a host go only in the write access list. These entries belong to the Claude Tag API, in beta for Claude Enterprise organizations only.